**Q: Which types does an action file in the email-agent demo need, and where do they come from?**

Action templates, the one-click email operations in the email-agent demo of Anthropic's claude-agent-sdk-demos repository, import three types from `"../types"`. The demo's action-creator skill says to always import types from the correct location and gives this line:

```typescript
import type { ActionTemplate, ActionContext, ActionResult } from "../types";
```

`ActionTemplate` describes the template metadata and parameter schema, and it types the exported `config` object. `ActionContext` is the runtime context with all capabilities, which the handler receives as its `context` argument. `ActionResult` is the return type for the handler function, which is async and declared as returning `Promise<ActionResult>`.